**Catching up, writing up, and tracking in Slack**

After missing a long thread, you can ask Claude "what got decided in this thread, and what's still open?" When the discussion should become a document, send "turn this thread into a one-page decision doc". For the state of ongoing work, try "where are we on the migration? What's blocked and on whom?" These are the Claude Tag starter prompts for catching up, creating an artifact, and tracking a project, in that order.